**Q: Our GitLab is self-hosted with an internal CA. What does networking need to open before Claude can sync a plugin marketplace from it?**

Syncing an organization plugin marketplace from a self-managed GitLab instance (beta, Claude Team and Enterprise plans) has four requirements:

- The instance's hostname has to resolve to a public IP address.
- It has to accept inbound HTTPS connections from Anthropic's outbound IP addresses.
- It needs to make outbound HTTPS requests to api.anthropic.com, because webhook deliveries for automatic sync travel from your instance to that host.
- Because a private certificate authority issued your TLS certificate, you need the CA certificate in PEM format, which you enter when adding the GitLab configuration in Claude.

An instance whose hostname resolves only to a private address doesn't meet the first requirement.